`anthropic[bedrock]` is what you give pip to install Anthropic's Python SDK together with its Amazon Bedrock support. The SDK is Anthropic's library for calling Claude from code, and this install prepares a Python program to send requests to Claude in Amazon Bedrock. Run the command in a terminal, exactly as written, with the quotation marks:

```bash
pip install -U "anthropic[bedrock]"
```